**Q: `${user_config.*}` works in my plugin's MCP server env, so I used it in a monitor command too. Now the monitor won't start. Why?**

Monitors in a Claude Code plugin, the background shell commands that send their output to Claude, never get user configuration values. A monitor whose `command` references `${user_config.*}` doesn't start at all. Reading the option from the process environment isn't a workaround either, because monitor processes don't receive `CLAUDE_PLUGIN_OPTION_<KEY>`. What `command` does get is the plugin path variables, such as `${CLAUDE_PLUGIN_ROOT}`, and `${ENV_VAR}` values from the environment. Remove the `${user_config.*}` reference and build the command from path variables or ordinary environment variables.